**Connecting Claude to external services**

When Claude needs to be linked to an outside service, three building blocks do the connecting: tools, resources, and prompts. They are known as the core primitives of the Model Context Protocol (MCP). A developer who wants to study them while writing MCP servers and clients with the Python SDK can find them covered in Claude Academy's introductory MCP course, which lasts about 1 hour.